# `key` and `hold_key` Compared: Two Keyboard Actions in the Messages API Browser Toolset

The browser toolset in the Claude Messages API has two keyboard actions that name keys in the same way. They differ in how the press is controlled.

| | `key` | `hold_key` |
|---|---|---|
| Input type | `BrowserKeyInput` | `BrowserHoldKeyInput` |
| Effect | Presses a key or key chord | Holds a key or chord down for a duration, then releases it |
| `text` | The key, chord or space-separated sequence to press | The key or chord to hold |
| Numeric field | `repeat`, optional, 1 to 100, default 1 | `duration`, in seconds, 0 to 30 |
| `tab_id` | Optional string or null | Optional string or null |

A chord is a combination of modifiers and a key, written with "+", as in "ctrl+a" or "cmd+shift+p". The `key` action defines this syntax, and `hold_key` uses the same key names and the same "+" form. Common names such as "Return", "Tab", "Escape" and "BackSpace" are supported.

Sequences are documented for `key`: a space separates successive presses, so "Backspace Backspace Delete" is three presses in order. The `text` of `hold_key` is described only as a key or chord.

The numeric fields answer different questions. With `key`, `repeat` sets how many times to repeat. With `hold_key`, `duration` sets how many seconds the key stays down, and it is not marked optional.

An input for `key` that presses Tab three times:

```json
{"text": "Tab", "repeat": 3}
```

An input for `hold_key` that keeps Return down for two seconds:

```json
{"duration": 2, "text": "Return"}
```

Neither example includes `tab_id`. That field names the tab to act on, and both actions use the active tab when it is omitted.